**Asking for more after reaching a limit**

A notice above the message box in a Cowork project can offer a way to ask for more, together with a card in the chat reporting that a limit was reached. These two signs mean the user has hit a spend limit that the organization configured in its Claude apps gateway. They show up in Claude Desktop when it is deployed with the organization's own model provider and the project coordinator is on.